**Turning on automatic cleanup of Claude's Slack sessions**

Priya owns her design agency's Claude organization and has decided that Claude's Slack conversations should be dropped after 90 idle days. She needs to know where to click.

On the Enterprise plan, Claude Tag (Claude working in Slack) has a setting for this. Priya opens **Organization settings > Data and privacy** at https://claude.ai/admin-settings/data-privacy-controls and finds the **Retention period for Claude Tag sessions** row in the **Data retention** section. The row supports three changes:

- **Start**: select **Days** in the row's unit menu and enter the days.
- **Change**: enter the new number of days.
- **Stop**: select **Off** in the unit menu.

She selects **Days**, enters 90, clicks **Apply changes**, and then clicks **Confirm changes**. The period can be 30 to 36,500 days. It includes sessions already past the period, and deleted sessions can't be recovered.